# Tutorial: a first Rust program that talks to Claude Opus 4.6 on Bedrock

By the end of this tutorial you have a Rust program that uses the Anthropic Rust SDK to send one message to Claude Opus 4.6 through Amazon Bedrock's `bedrock-runtime` endpoint.

**Step 1: imports and entry point.** Bring in `platforms::bedrock` for the client, plus `MessageCreateParams` and `MessageParam` for the request. The call is asynchronous, so `main` carries `#[tokio::main]` and returns `anthropic::Result<()>`.

**Step 2: the client.** Start from `bedrock::ClientBuilder::from_env()` and name the AWS region with `.region(...)`.

**Step 3: the version header.** Claude Opus 4.6 belongs to the models numbered 4.6 or lower. For these, the builder must set `anthropic-version` to `bedrock-2023-05-31`. They don't support API version `2026-10-21` on Bedrock, and requests that send it can fail with a 400 error.

**Step 4: parameters and call.** Build the parameters, then await `client.messages().create(params)`.

```rust
use anthropic::{
    platforms::bedrock,
    types::messages::{MessageCreateParams, MessageParam},
};

#[tokio::main]
async fn main() -> anthropic::Result<()> {
    let client = bedrock::ClientBuilder::from_env()
        .region("us-west-2")
        .default_header("anthropic-version", "bedrock-2023-05-31")
        .build()?;

    let model = "global.anthropic.claude-opus-4-6-v1";
    let question = MessageParam::user("Hello, world");
    let params = MessageCreateParams::builder()
        .model(model)
        .max_tokens(256)
        .messages([question])
        .build();
    let message = client.messages().create(params).await?;
    Ok(())
}
```

**Step 5: try regional routing.** The program above uses the global endpoint, which routes dynamically to regions with capacity. A regional (CRIS) endpoint routes traffic through one geography instead. Edit one line:

```rust
let model = "us.anthropic.claude-opus-4-6-v1";
```

Two conditions apply: the model has to take the new prefix, and the client's region has to be one that the prefix covers. `us-west-2` satisfies the second condition for `us.`. The version header stays, because the model number hasn't changed.